**Q: I printed the CA fingerprint for every install of our Claude Enterprise MCP tunnel. Isn't that the complete list of what's in use?**

Not always. The proxy can use an old certificate authority (CA) that the command doesn't show. Before revoking anything, add the old fingerprint from your records if either case applies:

- A CA replacement failed or is unfinished, or a CA was lost, and some proxy, added hosts included, might still serve the old server certificate.
- An install that has ever connected to this tunnel prints nothing, or prints a fingerprint that an Owner can't find under **Certificates**.

If a case fits and you have no record, revoke nothing and contact your Anthropic account team. Research preview tunnels in claude.ai need release 3.0.0 or later.